A wedding planner's task app has grown untidy over several seasons. She has labels she barely remembers making and projects spread across different parts of her business, and she wants to see how everything is arranged before cleaning it up.

Her app is Things, and the Things (AppleScript) extension for Claude Desktop includes six tools that retrieve this kind of material from it: `get_areas`, `get_todos`, `get_projects`, `get_tags`, `get_tagged_items` and `get_recent`.

The names show what each one is for. `get_areas`, `get_projects` and `get_todos` cover areas, projects and to-dos, all kinds of items that the extension can also create. `get_tags` concerns the tags themselves, while `get_tagged_items` concerns the items that carry tags. `get_recent` is for recent items. She can work through the review inside a Claude conversation, since the extension links Claude Desktop and Things by AppleScript automation.